Caylent, the AWS cloud consultancy behind the Caylent Accelerate delivery system, adopted Claude internally before offering it to clients. "We became our own first customer before we built anything for anyone else," the team said. Caylent reported that more than 85% of its 900-plus-person company used Claude daily. It also reported that DevBench, its internal harness for large engineering backlogs, compresses hundreds of hours of effort into 10 to 20.